Any Slack member can bring Claude into a public channel by inviting it, which doesn't suit an organization that wants to sign off on every channel beforehand. The answer is to turn Claude on in the channels that have approval and then make "off" the default. Doing it in the reverse order cuts off teams in the meantime, because the off default reaches channels where Claude is already being used. This is the approved-channels allowlist of Claude Tag, built with the beta Claude Tag API, which only Claude Enterprise organizations can use.